**Audit logging, automatic cleanup and deletion**

Audit logging, automatic cleanup and deletion are three security controls of Anthropic-hosted Claude Code cloud environments. Audit logging records all operations in cloud sessions for compliance and audit purposes. Automatic cleanup reclaims a session's virtual machine (VM), where its shell commands and file edits run, after a period of inactivity. Deletion means that a user is free to delete a session at any time.